During review of a job-advert rewriting tool, a colleague suggests putting the broadest error check first, "so nothing slips through", with the special cases for Claude failures listed underneath.

With the Claude TypeScript SDK that order makes the special cases unreachable. Every exception class extends `Anthropic.APIError`, so a rate-limit or authentication failure also passes `instanceof Anthropic.APIError`, and the chain stops at the first match. Checks run from most specific to least specific, with the base class at the end:

```typescript
function report(error: unknown) {
  if (error instanceof Anthropic.BadRequestError) {
    console.error("Bad request:", error.message);
  } else if (error instanceof Anthropic.AuthenticationError) {
    console.error("Invalid API key");
  } else if (error instanceof Anthropic.RateLimitError) {
    console.error("Rate limited - retry later");
  } else if (error instanceof Anthropic.APIError) {
    console.error(`API error ${error.status}:`, error.message);
  }
}
```

The colleague's goal is still met, since the last branch catches the SDK exception classes that have no branch of their own.